**Fetching one group from the Claude Compliance API**

When a caller wants one particular group and not a list of groups, the Claude Compliance API takes that group's identifier in the URL path. The caller replaces `{group_id}` with the identifier and issues a GET request:

```
GET /v1/compliance/groups/{group_id}
```

Nothing follows the identifier in this path. On the Groups page of Anthropic's API reference, the single-group operation is titled Get Compliance Group.